**Our organization has HIPAA readiness enabled. Would a different model get async tools working on the Messages API?**

Changing the model won't help, because the restriction applies to the organization. Async tools aren't available to an organization with HIPAA readiness enabled, and a Claude Messages API request that uses them fails with the 400 error `not available for HIPAA-configured organizations`. A request uses async tools if it has the wait tool, a running result (`status: "running"`), or a late result (one that follows an earlier result of the same call).

To continue, turn the async calls into ordinary calls that each have one final result, and remove the wait tool from `tools`. Removing it invalidates the prompt cache from the start, and if responses have thinking blocks, the edits can also fail the prefix check.